`permissionDecisionReason` doubles as the evidence that a blocking hook works in the Claude Agent SDK. Take a Python callback that denies paths under `/etc`, and register it under `PreToolUse` (the event before a tool call) with a `Write|Edit` matcher. Next, ask the agent to create a file under `/etc`. The Write tool's result in the message stream contains the reason text, `Writing to /etc is not allowed`.

```python
async def block_etc_writes(input_data, tool_use_id, context):
    if input_data["tool_input"].get("file_path", "").startswith("/etc"):
        return {
            "hookSpecificOutput": {
                "hookEventName": input_data["hook_event_name"],
                "permissionDecision": "deny",
                "permissionDecisionReason": "Writing to /etc is not allowed",
            }
        }
    return {}


options = ClaudeAgentOptions(
    hooks={"PreToolUse": [HookMatcher(matcher="Write|Edit", hooks=[block_etc_writes])]}
)
```